Kwame, a graduate student who keeps research notes in conversations with Claude, asked a simple question: if a government ever requested his data from Anthropic, would he even find out, or would it happen silently?

Anthropic's policy for governmental requests says it will provide users notice if their data is requested. That commitment has limits. Anthropic will not give notice when it believes it is legally prohibited from doing so, or when other rare exceptions apply. The exceptions Anthropic names include situations where a child is at risk of harm and cases of emergency; the word "including" means these are examples rather than the full set. So for Kwame, the default is that Anthropic tells him, and going without notice is reserved for a legal prohibition or those rare circumstances.